**Q: Is there an older published edition of the reference Docker Compose file for the Claude Enterprise MCP tunnel? I like to start from something earlier than 3.0.0.**

No earlier published release of it exists. Release 3.0.0 of the MCP tunnel stack, which came out on December 15, 2026, was the first published release of the reference Docker Compose file. The same release was also the first published release of Helm chart 3.

Starting lower would put you outside support anyway, because Anthropic supports Helm chart 3.0.0 and later, plus the images of those releases. Release 3.0.0 shipped `tunnel-gateway` `v1.0.0` as the proxy image and `tunnel-client` `v0.4.9` as the tunnel client image. Verify the release before you deploy it; that step is identical on Docker Compose and Helm.